`new MantleClient(awsRegion: 'us-east-1')` gives PHP code a client for the Messages-API endpoint on Amazon Bedrock. The class lives at `Anthropic\Bedrock\MantleClient` in the Anthropic PHP SDK. Requests name the model with an `anthropic.` prefix. Four models are absent from this client: Claude Opus 5.6, Claude Sonnet 5.6, Claude Fable 5.2 and Claude Mythos 5.2.

```php
use Anthropic\Bedrock\MantleClient;

$client = new MantleClient(awsRegion: 'us-east-1');

$message = $client->messages->create(
    model: 'anthropic.claude-opus-5-5',
    maxTokens: 16000,
    messages: [['role' => 'user', 'content' => 'Suggest a name for a bakery.']],
);
```